The reference desk at a public library runs a Go chat assistant on the Claude API, and its developer wraps every call in a home-made goroutine with a timer. The timer can't tell a slow attempt from a stalled stream, so it cuts off good answers.

The Anthropic Go SDK already separates these cases with three controls:

- **Whole call:** a context with a timeout bounds everything, retries included.
- **Single attempt:** `option.WithRequestTimeout()` bounds each try separately.
- **Silent stream:** `option.WithStreamIdleTimeout()` decides how long a stream that has begun may deliver nothing. The default is 5 minutes, and `0` removes the limit. It can be passed to the client or to one request.

The developer can delete the timer, use the context for the overall deadline, and add the options for narrower limits.